**Counting buckets before you provision for EFS on Amazon S3**

Use these steps to work out what to build in AWS for Enterprise Frontier Safeguards (EFS), a beta Zero Data Retention offering that stores safety data in buckets you own. They apply to Claude Platform and Claude Platform on AWS.

1. **List your Anthropic organizations.** They may all live in a single AWS account. Each one still needs a separate bucket and a separate KMS key, and a bucket becomes tied to one organization once it is used.
2. **Decide whether workspaces get separate buckets.** Both platforms allow one bucket per workspace, which you pick in the Claude Console. If you're considering Google Cloud Storage instead, speak with your Anthropic account team beforehand, since Anthropic caps the number of buckets and workspaces.
3. **Don't double the count for Transcripts.** A workspace has a **Sealed Safety Data storage** setting for encrypted prompts, responses and model reasoning, and a **Safety Case and Transcript storage** setting for material your team can read. When a workspace uses both, point them at one bucket. Choosing a second bucket can save without complaint and still leave that bucket without Transcripts and Safety Cases.
4. **Create one infrastructure unit per bucket.** Multiple buckets can be connected from the same AWS account, provided that each has a dedicated CloudFormation stack or a dedicated Terraform folder.

Suppose one organization runs three EFS workspaces on Claude Platform on AWS and wants them separated. The result is three S3 buckets and three Terraform folders (or three stacks), with each workspace's two storage settings naming the same bucket.